**Self-hosted Claude Managed Agents: Anthropic's stated reason**

Self-hosted Claude Managed Agents, announced in private beta on November 12, 2026, exists because agents have taken on more critical work, according to Anthropic. The company lists fixing broken builds, testing releases, triaging alerts, and working through a bug backlog. Such agents run unattended on code and need access to internal systems. Anthropic says that for agents with that level of access, some teams want the whole service in their own environment, not just the sandbox where agent code runs. Before this release, that meant building the platform themselves.